**Q: We run Slack Enterprise Grid. When we tried `@Claude connect` for Claude Tag, the out-of-date error mentioned "this Slack organization's Claude app installation" rather than our workspace. Who fixes that, and where?**

That wording is the Enterprise Grid version of the out-of-date installation message. The cause is the same as in a single workspace: the Claude app needs a Slack permission that wasn't part of it when it was approved. On Grid, the message asks a Slack organization admin to reinstall the org-wide app. That admin does the org-wide reinstall from inside one of the Grid's workspaces, choosing **Install to entire organization**. Once the updated permissions are approved, run `@Claude connect` again to ask Claude for the pairing code that links Slack to your Claude organization.